Tomás works on a company-managed laptop at an insurance software firm. A friend at another company recommended two add-ons for his coding assistant, one for iMessage and one called "ralph-wiggum," and he assumes that both come from Anthropic.

These two Claude Code plugins have different origins. The iMessage plugin ships in the official `claude-plugins-official` marketplace. The "ralph-wiggum" plugin is a community plugin, and community plugins are not reviewed or sanctioned by Anthropic.

Because Tomás works in a managed environment, one that an administrator controls for his organization, he should check with that administrator before installing third-party plugins. In practice, he finds the iMessage plugin in `claude-plugins-official`, and he asks his administrator about "ralph-wiggum" first. The same check applies to any other third-party Claude Code plugin that he comes across.